The batch processing discount on the Claude API is 50% off every token in the request. Prompt-cache reads and prompt-cache writes are included, so the batch discount stacks with the caching discount. One limit applies to the caching side: inside a concurrent batch, cache hits are best-effort and cannot be counted on for every request.